**Classification comes before EFS or ZDR service**

Classifying an offering as promptable or non-promptable is a step to finish before you serve end customers, your own customers, with Enterprise Frontier Safeguards (EFS) or, on certain models, zero data retention (ZDR). Promptable means open-ended instructions to Claude and open-ended output; non-promptable means one or both are reliably limited. On Claude Platform the result sets which end customers you can serve and how many user profiles you need.